**I keep refreshing my token and nothing changes. What am I missing?**

*Ruby SDK, customer-owned storage setup on Google Cloud Storage. I've put a new `org:admin` token in `ANTHROPIC_AUTH_TOKEN` twice now, and it seems to be ignored.*

Look for an old `ANTHROPIC_API_KEY` in the same environment. When both variables are set, the Anthropic SDKs send the API key, and the `ant` CLI does the same. Your Enterprise Frontier Safeguards (EFS, in beta) storage requests would then leave with the key, and the token you refreshed would never be sent.

These Admin API requests require an access token with the `org:admin` scope, from an account that has the admin role. Remove the key and rerun the script:

```bash
unset ANTHROPIC_API_KEY
```